Anthropic's Founder's Playbook calls the design of the final solution concept "an important reality checkpoint" in the Idea stage. The test is whether the design addresses the problem that the validation process revealed, and not the problem the founder originally assumed going in. Founders are told to use Claude to develop and challenge the concept from every angle, asking what the gaps are, what alternatives exist, and what would have to be true for the solution to work at scale.